`httpx2.TransportError` is the exception to catch in the Claude Python SDK when a connection drops or stalls in mid-stream. It comes from `httpx2`, the SDK's HTTP library, and `anthropic.APIError` does not catch it. `APIError` handles the rest: error responses, error events in a stream, client timeouts, and connection failures before a response. In this example, `read_stream()` is the application's own streaming code:

```python
try:
    read_stream()
except anthropic.APIError:
    ...
except httpx2.TransportError:
    ...
```